**Q: I'd like one helper script to serve several managed MCP servers in Claude Desktop. Last I knew, helpers ran with no arguments. How can the script tell the servers apart?**

That limit ended with Claude Desktop v3.6556.1 (2026-10-22), which gave `managedMcpServers` entries two ways to inform a helper script.

First, an entry can pass arguments: `headersHelperArgs` on remote and web search entries, or `envHelperArgs` on local entries. Second, an entry's helpers, `oauth.clientSecretHelper` included, receive the entry's `name` in `CLAUDE_CODE_MCP_SERVER_NAME`, so a shared script can branch on that value.

Your recollection still holds for older devices. Releases before v3.6556.1 ignore the argument lists and run the helper with no arguments, so the script should handle that case until all devices are updated.